After you turn on **System assigned** under an Azure resource's **Identity** page, or attach a user-assigned identity there, one value has to be carried over to Anthropic. It is the GUID that Microsoft Entra ID puts in the token's `sub` and `oid` claims, and the federation rule for the Claude API matches it. User-assigned identities show it on the managed identity resource's **Overview** page, and the resource's **Identity** page is the place to look otherwise. Azure labels it **Object (principal) ID**.